**Q: Since every Claude skill at Brainlabs is open to the whole company, I assume running one lets you reach whatever data its author could. Have I got that right?**

No. The openness means that anyone at the media agency can read the details of any skill, which is a custom extension to Claude in its Claude Cowork deployment. Data access is a separate matter. Anthropic's case study says data stays isolated by design: a skill only pulls what the person running it is already authorized to access. Every skill also has a designated owner who reviews and approves changes before it goes live, so that quality and access controls keep pace as the library grows. Brainlabs handled security and governance cautiously and in stages.